**Claude Opus 5 thinking blocks and edited history**

On the Claude API, a request to Claude Opus 5 doesn't have its thinking blocks compared with the system prompt, tools, and messages they originally followed. Blocks written by Claude Opus 5 also fall outside that comparison when sent to a model that does run it. Both the block's author and the request's target must be models with preserved thinking, a group that includes Claude Sonnet 5.6 and Claude Mythos 5.2. Only then does the comparison, called the prefix check, take place.